**MCP tunnels on Claude Platform: from setup to usable**

An MCP tunnel, a research preview feature of Claude Platform, links a workspace to Model Context Protocol (MCP) servers in your private network. It becomes active when it has an active CA certificate and its tunnel stack (cloudflared plus Anthropic's proxy, both running in your network) is connected. From then on, Claude Managed Agents and the Messages API can call the servers behind it. A tunnel made in the Claude Console is not offered as a connector in claude.ai.